The new projects experience is one of two kinds of claude.ai project; classic projects are the other. The difference shows up in the project tag endpoints, a beta feature on Claude Platform that uses an Admin API key. When a request concerns a project in the new projects experience, the response field `claude_project_id` holds that project's `chan_` ID.